A teacher asked Claude to create a PNG chart for a lesson, took a screenshot of it, and pasted the screenshot into his slides. Later he wants to show a colleague where the chart came from, uploads the screenshot to the free Claude Content Checker, and gets no result.

The explanation lies in how Claude marks files. When Claude generates a supported file type, PNG and JPEG among them, it attaches a Content Credential, which is signed provenance metadata following the C2PA open standard. Because that mark is metadata on the file, a screenshot, a format conversion, a re-save or a similar step can strip it. The teacher should check the original PNG that Claude produced, and he should not take the empty result on the screenshot as evidence that Claude wasn't involved.